**Console only, or console plus conversations?**

Consider two organizations that both run Claude Desktop on 3P (third-party provider mode) from the Enterprise Admin Console for Desktop 3P, which Anthropic hosts. One uses Claude Platform on AWS or Claude Models on Google Cloud (Anthropic managed), so Anthropic's terms cover its users' conversations as well as the console. The other reaches Claude through Amazon Bedrock, Microsoft Foundry, Google Cloud's Agent Platform or a compatible gateway, so those terms cover only its console use, absent a mutual agreement to the contrary. In both cases the terms are Anthropic's Commercial Terms of Service.